# Decision guide: which way to turn on Claude Code's screen reader mode

Screen reader mode makes the Claude Code CLI print plain, labeled text in order. Check the version first, since the mode requires Claude Code 2.1.181 or later. After that, the choice among the three methods depends on how long the mode should stay on.

**Only this session.** Start Claude Code with the flag. This suits a first trial of the mode.

```bash
claude --ax-screen-reader
```

**Every session in one terminal.** Set the environment variable, and each session started in that terminal uses the mode.

```bash
export CLAUDE_AX_SCREEN_READER=1
claude
```

**Permanently.** Add an entry to the Claude Code settings file, located at `~/.claude/settings.json`.

```json
{
  "axScreenReader": true
}
```

## Confirming the result

Whichever method is used, the first line of the session announces that screen reader mode is on. From Claude Code v2.1.206 onward, the announcement also names the method:

| Method | First line in v2.1.206 and later |
|---|---|
| Command-line flag | `[Screen Reader Mode: on via flag]` |
| Environment variable | `[Screen Reader Mode: on via env]` |
| Settings file | `[Screen Reader Mode: on via settings]` |

A person who has just edited `~/.claude/settings.json` can therefore start a new session and listen for `via settings` on the opening line.